A head of product at a scheduling software company has a dozen ideas for AI features and no way to know which ones customers will want. She also worries about the cost of rolling them out widely, and looks for how a peer handled both concerns.

Anthropic's case study on Otter, the AI Meeting Assistant, speaks to each. On cost, it says that Claude's combination of technical capabilities and competitive pricing made enterprise-wide deployment feasible for Otter.

On choosing among ideas, the case study reports that Otter uses Claude for many new features. Two reasons are given. Claude allows quick experimentation, and it gives Otter an easy way to gain customer feedback on whether a feature may be useful or not.